Stopping the containers felt like the whole job to the part-time sysadmin of a community theater, whose one server used to connect Claude to the costume inventory. Two leftovers remain: a scheduled task and a folder of credentials.

The old connection is a Claude Enterprise MCP tunnel marked "This is a beta tunnel", installed with Docker Compose and now replaced. After the old connectors are removed, run this in the old install's directory:

```bash
docker compose down
```

Next, remove that install's renewal job from the host's schedule. Check the working directory first, since a removal command run in the `mcp-tunnel-3` directory acts on the new install.

The folder waits until an Owner has archived the old tunnel. Then delete the old install's `data/` directory by its full path.